**One sender, many payers**

A single back end can serve several linked customers and have each one's Claude API usage charged to the right Claude organization. What changes from request to request is the user profile ID, for example `uprof_01HV9Z`, which identifies the developer's record for a customer and tells Anthropic whom to bill. The identity doing the sending stays the developer's own. In Linked billing (beta), that sending identity is called the operator service account.